While debugging a PHP translation queue, Oyelaran wants to inspect what the API sent back rather than only the parsed object. He is also tired of building a full object for each nested value when a plain array would do, and he worries about requests being repeated.

Version 0.5.0 of the Anthropic PHP SDK (anthropic-sdk-php), released on 2026-01-30, spoke to each concern. It added a `BaseResponse` class for accessing raw responses and split services into normal and raw types. Setters were changed to accept both model class instances and arrays. The release also added idempotency header support. He needs 0.5.0 or later and should plan for its two breaking changes: `omittable` was replaced with `null`, and all class properties moved to camel casing.